# Briefing: long-running dates and late-phase work in the integration tracker

**Subject:** How integration-management, the post-closing M&A skill in the corporate-legal plugin of Anthropic's claude-for-legal repository, handles key dates from the purchase agreement and the final phase of its workplan.

**Dates taken at initialization.** When `--init` is given a purchase agreement, the skill has Claude extract the Required Consents deadline and any escrow release dates from it. Required Consents are those the agreement lists in its schedule.

**Earn-outs.** Measurement dates and payment dates go into `pa_dates.earnout_milestones`. The owner field there is always "finance", because legal only tracks the date.

**Rep survival.** The skill notes that general, fundamental and tax representations typically have different survival periods. Claude is therefore instructed to take every period the agreement defines, keep each as a separate record, and never fall back on an assumed default. Survival comes up again at Day 180, where a medium-priority item calls for noting the upcoming expiry date.

**The rest of Day 180.** The remaining standard legal-owns items in that phase are high priority. Two of them hinge on the entity rationalization decision, a Day 90 recommendation to keep the acquired entity separate, merge it or dissolve it:

- An entity merger filing applies if the decision is to merge.
- An entity dissolution filing applies if the decision is to wind down.
- Full contract novation covers contracts that require the acquiror's name.

**Review status.** The plugin describes every output as a draft for attorney review and not a legal conclusion.